A small Bluesky content experiment under human review, built with a defensible comparison, decision rules and integrity checks, is what one Automations.app skill is meant to design. The skill is among the fifteen instruction-only workflows in the Claude marketplace plugin Bluesky Posts Skills by Automations.app, and it goes by the name `bluesky-editorial-experiment`.